# Filtering before context: a short lesson on newer web fetch versions

Suppose a user wants one table out of a very long annual report. Fetching the entire document spends tokens on pages that have nothing to do with the question. Claude's web fetch tool addresses this with dynamic filtering: Claude writes code, runs it over the fetched content, and loads only the filtered result into context. The same mechanism helps with extracting particular sections of long documents, handling structured data on webpages, picking relevant material out of PDFs, and cutting token costs on large files.

Enabling it is a matter of the version string in `type`. In the Python SDK:

```python
import anthropic

client = anthropic.Anthropic()

response = client.messages.create(
    model="claude-opus-5-6",
    max_tokens=4096,
    messages=[
        {
            "role": "user",
            "content": "Fetch https://example.com/annual-report and extract the revenue table.",
        }
    ],
    tools=[{"type": "web_fetch_20260318", "name": "web_fetch"}],
)
print(response)
```

The `tools` array holds one entry. Filtering runs on the code execution tool, but the API turns that on automatically for the request, so the developer does not list it.

Each newer feature has its own minimum version:

| Feature | Earliest version |
|---|---|
| Dynamic filtering | `web_fetch_20260209` |
| `use_cache` (optional; controls whether cached content may be returned) | `web_fetch_20260309` |
| `response_inclusion` (optional) | `web_fetch_20260318` |

The basic version, `web_fetch_20250910`, has none of the three.

Model and platform matter too. Dynamic filtering is available with Claude 4.6 and later models and Claude Mythos Preview. On Microsoft Foundry, deployments hosted on Anthropic support all versions, while those hosted on Azure are limited to the basic one. Versions from `web_fetch_20260209` onward are not eligible for Legacy ZDR or EFS ZDR (Zero Data Retention) by default because of dynamic filtering; `"allowed_callers": ["direct"]` on the tool turns filtering off.